Priya builds internal tools in Rust and wants Claude to call two weather lookups. Her first sketch is a long `match` on the incoming function name, with one arm per lookup that she must keep in sync by hand.

A Model Context Protocol (MCP) server written with the Rust `rmcp` crate does not need that dispatch table. In MCP, a tool is a function the LLM can call with user approval. In the MCP Rust weather server tutorial (revision 2026-07-28), the `#[tool_router]` macro on the server's `impl` block generates the routing logic automatically, and the `#[tool]` attribute marks each method that should be an MCP tool:

```rust
#[derive(Clone)]
pub struct Weather {
    tool_router: ToolRouter<Weather>,
}

#[tool_router(router = tool_router)]
impl Weather {
    fn new() -> Self {
        Self {
            tool_router: Self::tool_router(),
        }
    }

    // get_alerts and get_forecast follow, each marked with #[tool(...)]
}
```

Priya deletes the `match` and annotates her two methods.